Stretching a square image to fill a vertical ad slot looks like a mistake, and vertical placements carry most of the cheap impressions, according to Anthropic's ad-manager skill. From those two claims follows the skill's floor for any ad: both a square version and a vertical version, at minimum. The skill is part of the Small Business plugin, and the instruction is directed at Claude.